**Priority Tier commitments don't extend to Claude Sonnet 5.6**

Priority Tier is among the features that Claude Sonnet 5.6 lacks. The gap concerns customers who hold a Priority Tier commitment and are migrating Messages API code from one of four models: Claude Sonnet 4.6, Claude Sonnet 4.5, Claude Sonnet 4 or Claude Haiku 4.5. Their capacity plans for traffic sent to `claude-sonnet-5-6` should be drawn up without counting on it.